**Q: Can someone show a minimal working call that sets effort on Claude Opus 5.6? And what happens if I leave it out?**

With the Messages API, effort (the setting for how many tokens Claude spends on a response) is the `effort` key of the request's `output_config`. This Python SDK example runs one request at `medium`:

```python
client = anthropic.Anthropic()

response = client.messages.create(
    model="claude-opus-5-6",
    max_tokens=4096,
    messages=[
        {
            "role": "user",
            "content": "Compare message queues with direct HTTP calls between services",
        }
    ],
    output_config={"effort": "medium"},
)

for block in response.content:
    if block.type == "text":
        print(block.text)
```

If the request has no `output_config.effort` value, the model's default level applies. For Claude Opus 5.6 that default is `medium`, so this call behaves exactly as it would with the setting omitted.